A community radio station's engineering assistant wastes effort in three ways. It tests every backup stream after finding a working one, it opens huge schedule files in full, and it pulls entire transmitter logs into the conversation.

Programmatic tool calling addresses all three, because Claude writes code that calls the station's tools inside a code execution container. It requires `code_execution_20260120` or a later tool version, listed in each tool's `allowed_callers`, and a supported model such as `claude-opus-5-6`. Claude Haiku 4.5 doesn't support it. Three advanced patterns map to the problems:

* **Early termination:** the code stops as soon as success criteria are met, such as the first healthy stream.
* **Conditional tool selection:** a previous result, such as file size, decides which tool is called next.
* **Data filtering:** the code prints only the relevant part of a tool's output, such as the error lines.